An operations lead at a logistics firm wants to know which of the company's chat projects saw activity last Tuesday. A single total for the whole organization would not help her, because she needs the day broken down project by project.

The Claude API's Get Chat Project Usage endpoint fits the question, since it returns per-project activity for a given day. It sits among the organization analytics endpoints and is called with the GET method:

```
GET /v1/organizations/analytics/apps/chat/projects
```

Results use cursor-based pagination, meaning they arrive in pages and a cursor marks where the next page picks up. The analyst who writes the script for her should therefore not assume that one response holds every project. To cover Tuesday fully, the script follows the cursor through the pages of Get Chat Project Usage until none remain.